# How ARIA Divided the Work: Hosted Infrastructure and Product

ARIA (Adaptive Runtime Intelligence) is a factory-maintenance system built by Idriss Benguezzou and Adam Hnaien. It won the Best Use of Claude Managed Agents prize at Anthropic's Built with Opus 4.7 hackathon. A maintenance engineer uploads a manufacturer's PDF and answers four plain-language calibration questions, and the plant is profiled within 15 minutes. Five agents then watch live signals and produce a work order when a failure is detected or predicted to be imminent.

An agent system of this kind has two layers. One is the product: the domain logic, the design and the work orders that a maintenance team reads. The other is the infrastructure that the agents run on. In ARIA, Claude Managed Agents handled that second layer.

Hnaien named four pieces that Anthropic already hosts and that the team would otherwise have spent the hackathon week building:

- a sandboxed Python environment
- secure execution
- session persistence
- MCP (Model Context Protocol) dispatching

Because those pieces came with Claude Managed Agents, he said, the week went elsewhere: "Instead, we spent that week building the product around that infrastructure."

He also put a figure on the effect. In his words, relying on the hosted layer was "the difference between shipping ARIA in five days and shipping ARIA in five weeks." That comparison is Hnaien's own assessment of his team's project, as quoted in Anthropic's June 15, 2026 article on the hackathon winners.

For the product layer, both builders estimated that Claude Code wrote ~80% of the raw lines, while they made the domain logic and design decisions by hand.